**Separate working directories for co-hosted Claude Code runners**

Every runner needs a working directory of its own when several of them run Claude Code cloud sessions on a single host. In a self-hosted environment (public beta, Team and Enterprise plans), the arrangement is one container per runner, with storage mounted by that container alone and by no other runner's container. The path doesn't change from one container to the next even though the storage does, so all the runners receive an identical `--base-dir` value.